# Network paths in a Claude Code self-hosted environment

A self-hosted environment runs Claude Code cloud sessions on infrastructure that your organization operates. The feature is in public beta on Team and Enterprise plans and is off by default. A runner, the long-lived program you deploy, claims sessions and spawns a child Claude Code process for each one. Every connection these processes make is outbound, and Anthropic needs no inbound route into your network.

**Control plane.** The runner polls `api.anthropic.com` for work and posts setup-progress and failure events there, all over outbound HTTPS. The same polls serve as the runner's heartbeat.

**Git.** The runner clones from your git host and pushes to it over HTTPS or SSH, using credentials that your deployment provides. Credentials minted per session are one of the options. With the Anthropic git proxy, git traffic for repositories on github.com goes through `api.anthropic.com` instead.

**Session child.** The child process holds the session's event stream to `api.anthropic.com`. It also makes its own outbound calls for model inference and for git commands run during the session. When a session uses Anthropic-managed git, the child opens a WebSocket connection to `api.anthropic.com`, and github.com traffic from `git` and `gh` travels over it.

**Model inference.** The default is the Anthropic API. Each session gets the API endpoint from the control plane and authenticates with an OAuth token that Anthropic issues and scopes to that session.

**SCM connector.** The orchestrator, an optional autoscaling component that starts runners, has an optional SCM connector whose tunnel is a WebSocket connection to `api.anthropic.com`. The connector isn't available, so that tunnel doesn't open.